# Troubleshooting: first weeks on a nonprofit's Claude account

These entries assume an organization on Claude Team or Enterprise whose AI use policy follows Claude Academy's example text for nonprofits.

**Claude doesn't carry our organization's context from one chat to the next.**
Look at the "which tools" section of the policy, which states whether memory is on. If it is, switch it on yourself in Claude under Settings > Memory. With memory on, Claude keeps the organization's context between chats.

**I want to rate a response, but the chat names a donor.**
The data-handling section says whether Claude's feedback buttons are on or off. When they are on, the example policy tells staff not to submit feedback on any conversation containing client or donor details. Leave this chat unrated.

**I'm told to review Claude's drafts but don't know what a good review involves.**
Checking AI output well is a skill, and the AI Fluency for nonprofits course teaches it under the name Discernment. The example policy has every staff member who uses AI finish that course within their first 30 days.

**The system I need isn't connected.**
A connector links Claude to another system, and the policy names which ones are on. In the example, Google Drive and Gmail are connected and encouraged while Salesforce is listed as "not yet". Ask the policy owner, the person named at the end of the policy, before connecting anything else. Moving the task to a personal AI account is not a workaround, because work belongs in the organization's Claude account.